History-management levers for Claude Platform agent loops come in four kinds, each with its own job. Context editing clears old tool uses or thinking to make room in the context window. Compaction summarizes on the server and lowers the bill only in long sessions. Client-side pruning shrinks finished work phases, though on models that run the preserved-thinking check (a comparison of the conversation as sent) it invalidates later thinking blocks. Subagents keep bulky intermediate results out of the parent loop. All four matter only for deep loops with bulky accumulating results, and on a short loop they are pure overhead.